**So once I finish the intake questions for a new matter in product-legal, I still have to switch over to it myself, don't I?**

That's right. In Anthropic's claude-for-legal product-legal plugin, `/product-legal:matter-workspace new <slug>` follows the intake by writing `matters/<slug>/matter.md` from a template, seeding `history.md` with a single "Opened" entry and creating an empty `notes.md`. The skill then tells Claude not to switch to the new matter automatically. Claude is instructed to ask whether you want to make it the active matter now, pointing to this command:

```
/product-legal:matter-workspace switch <slug>
```